**Why doesn't my habit streak show up on my iPad?**

*I log it in a Claude widget on my iPhone. I figured it would sync through my account, or at least be in my backup.*

It does neither. Counts, streaks, lists, and other things you enter in a custom Claude for iOS widget (in beta on Pro, Max, and Ultra) are saved on the device where you entered them. They don't sync to another device, and they aren't included in your device's backups. A streak logged on your iPhone won't appear in the widget on your iPad.

Local storage doesn't mean the data never leaves the device. A widget can send what you enter to a site you allowed, a connected app, or Claude.